**Which model is my scheduled task using?**

Sometimes the model menu for a scheduled task in Claude Code Desktop says only **Default · Set by admin**, because Desktop couldn't name the organization's chosen model. The name does appear inside a run's session, in the row under the prompt box. To get such a session without waiting for the schedule, go to the task's detail page and trigger an immediate run with **Run now**, then open the resulting session.